# Severity and Cause: Two Statements, Two Vocabularies

In the claude-tag-oncall plugin for Claude Tag, the `incident-investigate` skill treats a statement about how severe an incident is differently from a statement about what caused it.

| | Severity | Cause |
|---|---|---|
| Vocabulary | The organization's own level names | The skill's finding format |
| How uncertainty is shown | It is stated as a guess, with the one fact that would move it up or down | One of five words is used: confirmed, probable, possible, unlikely, ruled out |

**Severity terms come from the team.** The setup skill `oncall-init` captures them in the team's section of the oncall memory, the shared notes that every channel reuses. Besides the levels and what each means locally, that section records who declares an incident and how often status updates are sent. A severity guess from Claude is supposed to be phrased in these terms and to name the one fact that would raise or lower it. The skill tells Claude not to put a confidence scale or a percentage on it.

**Certainty terms come from the skill.** The finding format grades certainty with confirmed, probable, possible, unlikely and ruled out. These words are reserved for the cause. A suspected deploy could be called a probable cause or be ruled out, but the severity level is not graded that way.

A report following the skill could therefore call a cause "possible" while giving severity as the team's own level, marked as a guess and followed by the deciding fact, with no number expressing how sure the guess is.